**What happens to prompts and responses in a structured request**

Once the API response is returned, the prompt and Claude's answer in a structured outputs request are not kept. Exceptions exist for legal compliance, for combating misuse, and for a model whose own data retention requirements apply. The status behind this handling is eligibility for zero data retention, or ZDR. For structured outputs, the feature that holds responses to a schema, that eligibility is qualified, and Covered Models are subject to restrictions.